**Questions and answers about the Zacks Data plugin**

*Which tools does the Zacks Data plugin list?*

Four tools appear on its page in the Claude marketplace: `get_income_statement`, `get_balance_sheet`, `get_cash_flow` and `get_company_snapshot`.

*Whose data does it use?*

The data comes from Zacks Investment Research, and the plugin offers it for use inside an AI chat. The listing sums this up in the phrase "Trusted Financial Data from Zacks Investment Research."

*What is Zacks Connect AI?*

Zacks Connect AI is the server described in the Zacks Data listing. The listing identifies it as an MCP server, where MCP stands for Model Context Protocol.

*What content does the server deliver?*

By the listing's account, Zacks Connect AI plugs market news, fundamentals, estimates and the Zacks Rank into an AI assistant.

*Is it limited to Claude?*

No. The listing names Claude, ChatGPT and Cursor as agents that Zacks Connect AI plugs into, and it extends the claim to "other MCP-compatible agents."

*Do the tool names match the content types one for one?*

They do not. The listing mentions four kinds of content and four tools, but the two lists use different terms. No listed tool name mentions the Zacks Rank, estimates or market news. The names refer to a balance sheet, a cash flow, an income statement and a company snapshot.

*Where is the plugin listed?*

Zacks Data can be found in the Claude marketplace at claude.com/marketplace/plugins/zacks-data.